The early reachability audit in the Claude Security plugin's attack-surface-analysis skill handles its items in two ways. Intended-early items, whose function requires running before a boundary, head the audit-attention list: they cannot be moved, so they earn scrutiny in proportion to their exposure. Unintended-early items, every state-ordering gap, and boundary bookkeeping defects are findings. For each finding, Claude is told to name the smallest change that would fix it: add the state guard, check state before parsing, gate the dispatch, or record the crossing. Designing and applying the change is out of scope.